**Connect from a terminal before adding an SSH host in Claude Desktop**

Users whose SSH remote sessions go through the built-in client should log in to a host one time from a terminal and only then add it in Claude Desktop. Two limits make this step necessary. The built-in client offers no prompt for accepting a new host key, and an `@cert-authority` entry doesn't help because the client doesn't evaluate it. What it requires is a plain entry for the host's key in `~/.ssh/known_hosts` on the device.